**Model size and token use on routine Claude Code work**

Larger and smaller Claude models, set to the same effort level, will both generally get routine work right, according to Lydia Hallie's July 7, 2026 article on Claude Code. The difference is cost. The larger model spends more tokens on extra verification steps, and each of its tokens is priced higher. For that reason Hallie says that moving to the smaller model during routine stretches "saves real money at no quality cost."